Anthropic's `k12-lesson-differentiation` skill, in its social studies teacher plan template, holds the Learning Objective constant: it is preserved from the source lesson (the lesson being adapted) and is the same for every tier. The Differentiation Overview after it is a single short paragraph of at most 3 sentences. It covers the approach, the source complexity entry point, the primary scaffold type and the essential question preserved across tiers. Standards are cited by code plus a gist of 10 words or fewer, since the header already quotes the target standard verbatim.